The founder of a restaurant staff scheduling app hears that a competitor lets franchise groups pay for AI usage from their own Anthropic accounts. She assumes this needs a private API or a special build, since her ordinary Claude API requests have no such option switched on.

What she needs on the request itself is a beta header. Claude API beta headers give developers access to experimental features and new model capabilities before those become part of the standard API. The capability here is Linked billing, a Claude Platform OAuth feature, and its header is `user-profiles-billing-2026-10-01`.

After she registers an OAuth app and a franchise group links its Claude organization, her back end adds that header to requests that send the `billing_policy` field. Claude Platform OAuth is prerelease software, so its endpoints, parameters and behavior can change during the beta.